**Reading the notice in a Code session**

Hana, a data analyst, opened the Code tab in Claude Desktop and saw text beginning `Your organization's policy isn't fully applied on this computer`. Her colleague, working only in the Claude tab, saw nothing and told her it was a glitch.

The message is the result of the policy status check in Claude Desktop 5.1231.0 or later. It appears when the Claude Code managed settings on the computer replace the organization's policy and lack a limit from it. The message names the missing limits, for example `sandbox.enabled: true`. It leaves out some values, such as folders, commands, and addresses, so the administrator looks those up in the configuration.

Sessions in the Claude tab show no message, so the colleague's quiet screen says nothing about the policy. Hana's session continues, and she can pass the named limits to her administrator.